Setting up a Claude Platform workspace from Python takes a name, while deactivating one takes its `wrkspc_` ID and is permanent. Seconds after deactivation, all Developer API keys made for the workspace are archived, and organization-scoped keys lose the ability to act there. With Admin API credentials in the environment, the Anthropic Python SDK does these jobs through `client.organization.workspaces.create` and `client.organization.workspaces.archive`.

```python
import anthropic

client = anthropic.Anthropic()

workspace = client.organization.workspaces.create(name="Production")
print(f"id: {workspace.id}, name: {workspace.name}")

# Irreversible.
old = client.organization.workspaces.archive("wrkspc_01JwQvzr7rXLA5AGx3HKfFUJ")
print(f"id: {old.id}, archived_at: {old.archived_at}")
```